**Q: We sometimes get submissions where the clinical notes are hard to pull data from. Does Anthropic's prior-auth-review-skill just push ahead when it isn't sure what it extracted?**

It does not continue silently. The skill, in the anthropics/healthcare repository, treats this as a data quality issue with a set threshold: if clinical data extraction confidence is below 60%, Claude is told to warn the user. The warning gives the confidence score and identifies the low-confidence areas. Claude then offers three options, which are to continue, to request additional documentation, or to abort. The person running the prior authorization review chooses among them.